**Q: Does a helper that's defined on the spot get my agent's MCP servers, or does it start empty? Claude Managed Agents.**

It gets them. A helper like that is an inline agent: it isn't saved, and it's defined by the session's agent or by a workflow when the work is handed out. It uses the model, tools, MCP servers and skills of the agent that the session runs.

The other kind is a predefined agent, one you created beforehand and list in the `multiagent` block. It brings its own model, system prompt, tools, MCP servers and skills. Either kind can act as a subagent or run in a workflow.

Managed Agents is in beta. These settings belong to the `multiagent_20261001` type, which Amazon Bedrock doesn't offer.